# Reading the enterprise-devops Manifest, Field by Field

enterprise-devops is a fictional Claude Code plugin used as the advanced example in the plugin-structure skill, part of the plugin-dev plugin in anthropics/claude-plugins-official. Its manifest, `plugin.json`, has two kinds of fields: those that describe the plugin and those that point to its components.

## Descriptive fields

- `name` is "enterprise-devops" and `version` is "2.3.1".
- `description` is a plain string summarizing the plugin.
- `author` is an object with three keys: `name`, `email` and `url`.
- `homepage` is a URL string.
- `repository` is an object with a `type`, here "git", and a `url`.
- `license` is "Apache-2.0".
- `keywords` is an array that includes "devops", "kubernetes" and "terraform".

## Component fields

These four fields close the manifest:

```json
"commands": [
  "./commands/ci",
  "./commands/monitoring",
  "./commands/admin"
],
"agents": [
  "./agents/orchestration",
  "./agents/specialized"
],
"hooks": "./hooks/hooks.json",
"mcpServers": "./.mcp.json"
```

The `commands` value is an array with one entry per category subdirectory. Each of those folders contains commands written as Markdown files.

The `agents` value is also an array, and its two entries match the two roles that the agent Markdown files are grouped by. Agents such as deployment-orchestrator.md and rollback-manager.md are in `agents/orchestration/`, while kubernetes-expert.md, terraform-expert.md and security-auditor.md are in `agents/specialized/`.

The `hooks` and `mcpServers` values have a different shape. Each is a single string that names a configuration file: `hooks.json` for hooks and `.mcp.json` for the plugin's MCP server definitions. Whether it appears in an array or alone, every component path in this manifest is relative and begins with `./`.